# Field reference: recording the origin of self-hosted Claude Code sessions

To report on usage of a Claude Code self-hosted environment (public beta, Team and Enterprise plans), a wrapper script can record variables that the runner sets at session start.

| Field | Wrapper variable | Example or form |
| :- | :- | :- |
| Session ID | `CLAUDE_CODE_REMOTE_SESSION_ID` | `cse_...` |
| Session UUID | `CLAUDE_CODE_REMOTE_SESSION_UUID` | canonical UUID |
| Client surface | `CLAUDE_RUNNER_CLIENT_PLATFORM` | `desktop_app` |
| Slack channel or direct message | `CLAUDE_CODE_REMOTE_SLACK_CHANNEL_ID` | `C0123ABCDE` |
| Slack thread timestamp | `CLAUDE_CODE_REMOTE_SLACK_THREAD_TS` | `1700000000.000100` |
| Slack thread link | `CLAUDE_CODE_REMOTE_SLACK_THREAD_URL` | link to the thread |

Lifecycle hooks know the same session as `CLAUDE_RUNNER_SESSION_ID` in `session_...` form. The UUID variables agree between wrapper and hooks, which makes the UUID a usable join key. To get the ID displayed in the session URL, substitute `session_` for the `cse_` prefix.

The client surface needs Claude Code v2.1.229 or later. Other values include `web_claude_ai`, `ios`, `claude_code_cli`, and `scheduled_trigger`. It is recorded once when the session is created, so wrapper and hooks report it identically, and it is absent when no surface was recorded or recognized. Use it for adoption analytics and labelling, never to authorize anything.

The Slack fields apply to Claude Tag sessions, and the two thread fields apply to a session that belongs to one Slack thread. Any of the three can be unset, so test them separately. Store the channel ID with the timestamp, since a timestamp identifies a message only inside one channel.